Paying for reasoning that the model never uses isn't a risk of resending it to the Claude API. Blocks that the current model can't read are dropped free of charge, and on later user turns billing covers only the blocks that the API keeps, a choice that it makes by model. Manual cleanup has its own cost, as deleting a different model's reasoning forfeits a fallback credit. The practical rule is to send thinking blocks back across user turns and model changes.